Normally a Claude Code self-hosted runner locks to an owner when it takes its first session. To dedicate a runner to a known person from the moment it starts, supply that person's email address or `user_...` ID, from the environment's organization, through `SELF_HOSTED_RUNNER_LOCK_TO_ACCOUNT` or `--lock-to-account`. One consequence is that Claude Tag channel sessions, having no account, will never land on that runner. Self-hosted environments are a Team and Enterprise public beta for running Claude Code cloud sessions on your hosts.

```bash
export SELF_HOSTED_RUNNER_LOCK_TO_ACCOUNT=dev@example.com
```